`CLAUDE_CODE_DISABLE_ADAPTIVE_THINKING=1` is a Claude Code workaround, on Claude Opus 4.6 and Claude Sonnet 4.6, for LLM gateway `400` errors that name `thinking` or `adaptive`, such as `Input tag 'adaptive' found`. Those errors mean the upstream model build behind the gateway doesn't accept adaptive reasoning. Claude Code requests adaptive reasoning for Opus 4.6, Sonnet 4.6, Claude Haiku 5.5, Claude Fable 5 and later models, and the general fix is to upgrade the gateway's upstream.

```bash
export CLAUDE_CODE_DISABLE_ADAPTIVE_THINKING=1
```